**Worker cloud credentials: keep them beyond tool calls**

AWS or Google Cloud credentials that belong to a self-hosted worker must stay out of reach of tool calls in Claude Managed Agents (beta). With async tools, the agent calls tools from scripts, and a script whose calls can use those credentials can confirm its own call. Run tool calls in a place where they can reach neither the credentials nor the cloud metadata server.